**Keyless Foundry direct (Claude for M365)**

Keyless Foundry direct lets Claude's Office add-in authenticate to a Microsoft Foundry resource with each user's Microsoft Entra ID token instead of the resource API key. It has two requirements:

- The organization's own Entra app registration, with the Azure Cognitive Services `user_impersonation` delegated permission, admin-consented.
- The Cognitive Services User role on the Foundry resource, held by the users.